**`FederationIssuer` object**

`FederationIssuer` is the object that the Claude API's Get Federation Issuer endpoint returns. It represents a registered external OIDC identity provider. A caller receives it by sending `GET /v1/organizations/federation_issuers/{federation_issuer_id}` with the issuer's `fdis_...` ID in the path. That request requires an OAuth access token with the `org:admin` scope, and Admin API keys are not accepted.